The team behind a PHP warehouse dashboard has two plans for Claude. It should look up stock levels by calling the team's own functions, and it should return reorder suggestions in a fixed shape that the code can consume. One engineer has heard of the Agent SDK and proposes building on it.

That route is closed in this language, because the Agent SDK is not available for PHP. The official Anthropic PHP SDK does cover both needs with its own helpers. For the stock lookups there is a tool runner, a beta alternative to writing the tool loop by hand, reached through `$client->beta->messages->toolRunner()`. For the fixed-shape replies there are structured output helpers, used through `StructuredOutputModel` classes.

The choice of client matters. Through at least version 1.22.0, the Bedrock `MantleClient` and `Foundry\Client` have no `->beta` and don't take `StructuredOutputModel` classes.